# `inferenceModels` as the model picker's fallback in Claude Desktop on 3P

`inferenceModels` is the list that the model picker in Claude Desktop on third-party (3P) falls back to when the LLM gateway's `/v1/models` endpoint can't be reached or answers with an error. If `inferenceModels` is empty in that situation, the picker is empty too. When models are missing from the picker, inspect both this list and the gateway's response to `GET /v1/models`.